**Q: Upgrading Claude models is just changing the model ID string in my API call, right? Everything else carries over?**

Not reliably. Changing only the model ID can cause errors, so go through the migration guide for the Claude model you are moving to.

Your effort setting also needs a fresh look. The `effort` parameter controls how much the model thinks, calls tools, and verifies its own work. Its default level can differ between models, and so can the amount of thinking at a given level. Claude Opus 5 defaults to `high`, for instance, while Claude Opus 5.5 defaults to `medium`. Run a new sweep of effort levels on the new model, using your own tasks, before you settle on a setting.